Processing a refund, looking at an invoice or checking the status of an order are tasks a support agent can carry out directly once it is connected to Stripe. Chatbase, a customer support platform that uses Claude, gives its AI agents these abilities through API integrations with business systems, and companies can optionally keep a human overseeing sensitive operations.